**Q: I've been telling my team to expect a few weeks, not a few days, between submitting our app to the Zoom App Marketplace and getting through review. Is that about right?**

That matches the estimate in the Zoom plugin's Marketplace Publishing & ISV Guide, which says the review period typically takes 2-4 weeks. The Zoom plugin is partner-built and is in Anthropic's knowledge-work-plugins GitHub repository. The guide gives 2-4 weeks as a typical duration. In its list of publishing steps, the review period comes after submitting the app in the Marketplace portal, and it is followed by a separate step for addressing feedback, in which any issues found are fixed, before approval puts the app live.